# Worked Example: A First Sign-In to Claude for Government from Claude Desktop

Dana, an IT administrator, is testing Claude Desktop on a pilot laptop. She has just entered her agency's bootstrap address, the URL that points the app at Claude for Government, in the app's configuration window.

She clicks **Apply Changes** and then **Save & Restart**. When the app comes back, the sign-in screen has gained a second choice, **Sign in with your organization**, next to the claude.ai option. She selects it.

The app contacts the Claude for Government host to start a sign-in, shows the pairing code it gets back, and opens the host's sign-in page in her default browser. That page asks for her agency email address. The browser then moves to the sign-in service and onward to her agency's identity provider, where she enters her agency credentials. Next she acknowledges the system-use notification, checks that the code in the browser equals the code in the app, and approves.

Claude for Government now issues the app a session for Dana, and the app stores that session on the laptop in encrypted form. Switching back to Claude, she sees **Continue as** with an email address. It is hers, so she clicks **Continue**. Because this laptop was configured by hand, the app also shows a **Gateway base URL**, which she allows after confirming that it is on the agency's Claude for Government host.

What Dana can use is set by the configuration the app downloads for her: product availability; tools, connectors, and plugins; network and folder limits; a banner message; and telemetry, update, and restart settings. Each is managed in the Claude for Government portal. The models she can pick come from her seat tier.